**Name arguments for `claude attach` and `claude logs`**

`claude attach` and `claude logs` accept part of a background session's name in place of its short ID, starting with Claude Code v2.1.290.

```bash
claude logs "auth refactor"
```

There is a limit on `claude attach`: it opens a session by name only while that session's process is running. For a stopped session that you want to restart, pass the ID.